# Worked example: replacing a tool and wiring an abort signal in the Anthropic TypeScript SDK

Suppose an agent queries a primary database through a runnable tool named `query_database`, and a replica should take over if the primary goes down. The agent uses the beta `BetaToolRunner` from the Anthropic TypeScript SDK with the `inline-tools-2026-09-15` beta. Both `primaryQueryTool` and `replicaQueryTool` are runnable tools defined with the same name, and `primaryIsDown()` is an application check.

```ts
const runner = anthropic.beta.messages.toolRunner({
  model: 'claude-sonnet-5-6',
  max_tokens: 1000,
  betas: ['inline-tools-2026-09-15'],
  messages: [{ role: 'user', content: 'How many orders shipped late last week?' }],
  tools: [primaryQueryTool],
});

const controller = new AbortController();
runner.setRequestOptions((prev) => ({
  ...prev,
  signal: controller.signal,
}));

for await (const message of runner) {
  if (primaryIsDown()) {
    runner.addTools(replicaQueryTool);
  }
  const toolResponse = await runner.generateToolResponse();
  if (toolResponse) {
    console.log('Tool results:', toolResponse.content);
  }
}
```

The `setRequestOptions()` call attaches the abort signal to upcoming API calls and tool executions. The mutator form keeps whatever options, such as headers, were already set. A plain object, `runner.setRequestOptions({ signal: controller.signal })`, is the other accepted form.

Because `replicaQueryTool` shares its name with an existing runnable tool, `addTools()` swaps it in immediately. A `query_database` call that the model already placed in the current message therefore runs against the replica. A runnable tool with a new name would become callable starting with the request that carries its definition.

Finally, `generateToolResponse()` gets the tool response for the last assistant message if it has tools to execute, which is why the code tests the value first. No argument is passed, so the tools' `run` methods receive the signal from the request options. Passing a different `AbortSignal` as the argument would send that one to them instead.